When a developer pastes in the values they passed to the Zoom Meeting SDK, secrets should be redacted, though `sdkKey` is OK to share. The values wanted, exactly as used and in their real formats, include:

- `meetingNumber` (digits only)
- `passcode` / `password`
- `userName`
- `sdkKey`

This request is part of "Meeting SDK Triage Intake (What to Ask First)", the troubleshooting checklist in the Zoom plugin for Claude.